**TLS fingerprints (JA3, JA4) and Anthropic's requests**

TLS fingerprints such as JA3 and JA4 are not a dependable way to recognize the requests Anthropic sends to your systems, such as tool calls to your MCP server. A software update on Anthropic's side can alter the fingerprint at any time. Don't build identification of Anthropic's outbound traffic on a JA3 or JA4 value.